A fantasy-football site puts PgBouncer 1.26, set to transaction mode, between its agent servers and their database. The engineer preparing a return to 0.18.0 has edited every old configuration file and considers the job ready.

One change lies outside those files. Self-hosted Claude Managed Agents 0.18.0 and earlier can stall behind PgBouncer 1.26 or later in transaction mode, so a rollback to any of those releases includes leaving transaction mode.

It's one of three outside changes that these releases can need. They ignore an environment's own host list and changes to what a role may do, which must move to a firewall or identity provider. They also ask a custom authorization service only about whole resources, so a rule denying part of a resource must deny all of it before the rollback.